**`CLAUDE_CODE_DISABLE_EXPERIMENTAL_BETAS` and auto mode review**

`CLAUDE_CODE_DISABLE_EXPERIMENTAL_BETAS=1` affects how Claude Code's auto mode gets actions checked. Before February 16, 2027, setting it while `CLAUDE_CODE_AUTO_MODE_SERVER` is left unset makes Claude Code stop asking for server-side classifier review, the check the server performs as part of the session's model requests. Some exceptions exist, and Claude Code's guidance on disabling pre-release capabilities describes them.

```bash
CLAUDE_CODE_DISABLE_EXPERIMENTAL_BETAS=1 claude
```